**Q: I've got semantic plus keyword retrieval working and want numbers at a few cutoffs. Is there a ready-made evaluation function in Anthropic's contextual retrieval example?**

Yes, `evaluate_db_advanced`, in the Python code of the Claude Cookbook guide "Enhancing RAG with contextual retrieval" (September 13, 2024). It evaluates hybrid semantic plus BM25 search at several values of k, the number of top results considered:

```python
def evaluate_db_advanced(
    db: ContextualVectorDB,
    original_jsonl_path: str,
    k_values: list[int] = None,
    db_name: str = "Hybrid Search",
):
```

When `k_values` is `None`, it uses `[5, 10, 20]`. The function loads the JSONL evaluation set from `original_jsonl_path` and builds the Elasticsearch BM25 index itself from your `ContextualVectorDB` (the contextual embedding store), so you don't pass an index in. You get back a dict mapping each k to its results and a breakdown of semantic versus BM25 contribution.